**The local Microsoft 365 connector and the proxy**

The local Microsoft 365 connector in Claude Desktop on 3P sends its calls to Microsoft through the app proxy, meaning the pinned `egressProxyUrl` or `egressProxyPacUrl` if set and the OS proxy settings otherwise. The app resolves it for the Microsoft Graph host at the time it starts the connector. In Claude Desktop 20.24353.0 or later, if `egressProxyPacUrl` is set and the connector starts without a proxy, the connector follows the PAC (proxy auto-configuration) script for each host.